When several subagents are being collapsed into one agent loop, the changes need a sequence. One stated rule does the merges of subagents first, follows them with folds into the main agent, and ends with the changes that turn a subagent into a tool. Within each of the three groups the busiest subagent comes first, and every change takes a single line. This ordering heads the worklist in `examples/support-desk/example-run/plan/PLAN.md`, the plan that an audit of a fictional retailer's sample support desk produced on 2026-10-08, kept in Anthropic's single-agent-loop-kit repository on GitHub.